**Eight hex characters are easier to store than sixty-four. Can I record `key_hash` as the identity of a trusted transparency log key?**

Don't. In the Access Transparency log's key set (beta), `fingerprint` is the SHA-256 of the key's DER `SubjectPublicKeyInfo`, written as 64 lowercase hex digits. `key_hash` is just the first 4 bytes of it, as 8 lowercase hex digits. Its job is to select which key matches a checkpoint's signature line, and it is not an identity. For example, Anthropic publishes key hash `1dff5fe4` with fingerprint `1dff5fe420d49743fe444a04fc17f818eea856699dec2ebbc24df15602c74a58`.

Only the key bytes go into `key_hash`, so it stays the same whatever the origin is. That sets it apart from the key ID that the base signed-note format defines for Ed25519 keys, which depends on the name.